Having connected Claude Code to a hosted tool last month, a QA engineer now wants to plug in a program that runs on her own computer. She copies her old command and gets stuck: there is no web address to paste, and she doesn't know what to put for the connection type.

For a local MCP server (a Model Context Protocol tool program that Claude Code starts on her machine), she can drop the `--transport` flag entirely, because `stdio` is the default transport. In place of a URL she writes the `--` separator, and everything after it is the command Claude Code runs to start the server:

```bash
claude mcp add playwright -- npx -y @playwright/mcp@latest
```

Here `playwright` is the name she picks for the server, and `npx -y @playwright/mcp@latest` is the start command.